# Decision guide: who fixes an ignored `settings.read` value in Claude Code?

A mod's `settings.read` hook offers values when Claude Code reads settings. When a key is ignored, the debug log (start Claude Code with `--debug` or `--debug-file <path>`) indicates where the fix belongs.

**Fix your own hook** when your mod's name is followed by `settings.read hook skipped`, which means the hook failed with the reported error. Do the same when `the answer for <key> is no value the key can hold` appears and your value isn't one the key's settings reference entry allows.

**Turn off another mod** in three situations. A mod that runs before yours is logged with `answered settings.read without next()`, so your hook didn't run at that point. Or your value is valid yet `the answer for <key>` is logged, so another mod's hook sent the bad value; turn mods off one at a time and search each fresh log for the line. Or nothing in the log explains the key, but an earlier mod has a `settings.read` hook that changes it.

**Ask your administrator** when the mod to turn off was deployed by your organization. Also ask when `settings.read bypassed by cc-plugin-sec-default` names your mod: the built-in guard skipped your hook, and the administrator can install the mod as one of the organization's.

**Use a settings file** when the log says `settings.read: the merge never settles for <key>`, since those keys retain the settings sources' values. It is also the answer when neither a log line nor an earlier hook accounts for the key.

**Investigate further** on `settings.read: refused to the engine`. Claude Code's request for settings was refused and your value wasn't applied, so identify what refused it.